A correct path and correct IDs are not enough to open a session thread stream in Claude Managed Agents (beta). Thread endpoints such as `GET /v1/sessions/{session_id}/threads/{thread_id}/stream` sit behind the beta gate, and for a request carrying no managed-agents beta header (`managed-agents-2026-04-01`) they are simply not there. A mistyped path, session ID, or thread ID looks the same from the client's side. All of these mistakes produce one symptom, a 404 on the stream URL.